Customers of a print shop received two shipping labels for one order after the developer's client reconnected and reprocessed old tool calls. The client needs to know which calls are already finished.

In a Claude Managed Agents session with async tools, each call gets at most one result, and the result event names its call in a field that depends on the event type. A Python client can collect those IDs into a set of closed calls:

```python
closed: set[str] = set()

def note_result(event) -> None:
    if event.type == "user.custom_tool_result":
        closed.add(event.custom_tool_use_id)
    elif event.type in ("agent.tool_result", "user.tool_result"):
        closed.add(event.tool_use_id)
    elif event.type == "agent.mcp_tool_result":
        closed.add(event.mcp_tool_use_id)
```

The handler skips any tool-use event whose ID is in `closed`. The label-buying function, a custom tool that the shop's own code runs, checks again that `call.id` isn't in `closed` just before the purchase, since that step can't be undone.